**Decision guide: how should a Managed Agents session refer to its agent in Go?**

Every session in Claude Managed Agents starts from an existing agent, the persistent object that carries the model, system prompt and tools. A Go program that provisions in code therefore calls `client.Beta.Agents.New` first. After that, the `Agent` field passed to `client.Beta.Sessions.New` can take different forms. Both calls sit in the beta namespace of the Anthropic Go SDK.

**You only need to name the agent.** Pass the ID string through the `OfString` variant:

```go
Agent: anthropic.BetaSessionNewParamsAgentUnion{OfString: anthropic.String(agent.ID)}
```

**You need a particular version of the agent.** Agents are versioned. Use the typed `OfBetaManagedAgentsAgent` variant of the same union, `BetaSessionNewParamsAgentUnion`. It takes a pointer to `anthropic.BetaManagedAgentsAgentParams`, where you set `ID` and `Version`. Check your SDK release before typing the field name: Go SDK 2.16.0 and earlier call it `OfBetaManagedAgentsAgents`, with a final "s".

**One session needs a different model, system prompt or tool list.** Use the `agent_with_overrides` form of the session's `agent` field. The changed values apply to that session alone.

| Need | Form |
|---|---|
| Reference by ID | `OfString` |
| Specific agent version | `OfBetaManagedAgentsAgent` |
| Model, system or tools changed for one session | `agent_with_overrides` |

None of the three forms removes the need for an agent. Overrides adjust an existing agent's configuration for a session, so the agent must still have been created beforehand.